`isLocalDevMcpEnabled`, `isClaudeCodeForDesktopEnabled`, `managedMcpServers`, `disabledBuiltinTools`, `allowedWorkspaceFolders` and `coworkEgressAllowedHosts` are Claude Desktop MDM keys that were in the baseline managed configuration listed under v1.3036.0 (2026-04-16). The boolean `isLocalDevMcpEnabled` allows user-added MCP (Model Context Protocol) servers, and the boolean `isClaudeCodeForDesktopEnabled` allows the Claude Code tab. The other four are arrays. `managedMcpServers` holds managed MCP servers, `disabledBuiltinTools` is a string array of disabled built-in tools, `allowedWorkspaceFolders` takes strings or objects for allowed workspace folders, and `coworkEgressAllowedHosts` is a string array of allowed egress hosts.